Deployments can end up permanently archived after an apply whose plan gave no sign of it. With the Anthropic Terraform provider, this happens when the agent they belong to is destroyed or replaced, and it affects all of that agent's deployments. It occurs even when that one apply also repoints them to another agent. The cause is ordering: by default, Terraform destroys the old agent before anything is moved over.